Every time Nadia, a front-end developer, opens a Claude Code conversation as a tab in its own section of the VS Code editor area, the files she clicks land somewhere else. She would like to stack her stylesheets in the same section as the chat.

Those sections are editor groups. When a conversation's tab opens in a new editor group, the Claude Code VS Code extension locks that group, so opened files go to another group.

To stop this, Nadia turns off the extension's `lockEditorGroups` setting. Its full name in VS Code's settings search is `claudeCode.lockEditorGroups`. After that, the extension no longer locks new groups.

Turning the setting off doesn't release existing locks. Any group that is already locked stays locked until Nadia unlocks it herself.